A 3D-printer help desk opens each chat with a message made of two blocks: the printer's manual, then the customer's question. The developer must decide which block gets the cache marker and hopes to adjust the choice mid-chat.

With Claude API message threads (beta, header `message-threads-2026-08-12`), the create request uploads the conversation and continue requests add only new messages. Position matters on that create request. A `cache_control` breakpoint on a message block before the last one, such as the manual, keeps working on every later turn. A breakpoint on the last block of a request's `messages`, such as the question, writes the cache on that request, and caching each new turn needs a breakpoint on every request.

Adjusting mid-chat isn't possible. A continue request can't send an earlier message again, so a sent breakpoint can't be moved or removed.